**My understanding is that every Claude Enterprise MCP tunnel is stuck with the beta tunnel certificate API. Correct?**

Not every one. The beta tunnel certificate API is what the `setup` component of the tunnel stack uses unless you provide your own certificates. An organization that prefers to stay off that API can supply them itself.

Some background: an MCP tunnel connects claude.ai to a private Model Context Protocol (MCP) server, and TLS encrypts each request from Anthropic to the proxy, `mcp-proxy`. The proxy has a server certificate signed by a certificate authority (CA), and Anthropic verifies that certificate. In a typical install `setup` creates both. If you bring your own, there are rules for the CA and for the server certificate, so check them against the tunnel's certificate requirements.